`list()` on `client.messages().batches()` gives Claude Java SDK code a listing of Message Batches, the asynchronous groups of Messages API requests created through the Batches API. Chaining `.autoPager()` onto it makes the listing something to loop over with `forEach`, and the lambda receives each batch in turn so that fields such as `b.id()` can be read.

```java
client.messages().batches().list().autoPager().forEach(b -> System.out.println(b.id()));
```